The zombie sweep is a reporting rule in the ONCALL.md template of Anthropic's On-Call Kit. The morning sitrep (situation report) lists every open incident with no update in a team-set period, shown as the placeholder `{{24h}}`. The weekly handoff lists the open incidents that have been quiet for a longer period, shown as `{{72h}}`. Each listing prompts humans to act, and the template's wording is "record still says active, thread silent since yesterday: close it or update it."